**Seeing the run history of Managed Agents deployments**

To review which runs the deployments in a workspace have produced, whether fired by a cron schedule or started manually, a developer using Managed Agents (beta) on the Claude API requests the list of run records. The response holds the records in `data`, typed as `BetaManagedAgentsDeploymentRun`, alongside a `next_page` cursor that points to more results. The operation that does this is named List Deployment Runs, and its route is:

```
GET /v1/deployment_runs
```